Seeing "too large to preview" beside a file in Cowork doesn't mean that Claude has lost access to it. Claude can still use that file at runtime, and it stays in the file list. The label only indicates that the file is bigger than 1 MB, the largest individual file size previewed by Cowork's in-app skill viewer.